While reviewing a change to a pub-quiz app, a curious teammate notices a new flag that makes Claude's scoring calls obey their schema. She asks what Anthropic keeps when the flag is on: the questions, the answers, the schema, or nothing.

The flag is `strict: true`, which enables strict tool use on the Claude API. Its eligibility for zero data retention (ZDR) is qualified, and restrictions apply to Covered Models. Prompts and Claude's outputs are not stored. Only the JSON schema is cached, for up to 24 hours since last use.

For the quiz app, the questions sent as prompts and the tool calls Claude returns fall in the part that is not stored. The scoring tool's JSON schema is the cached item, and the 24-hour window is measured from the last time that schema was used, not from the first.